Real-time market intelligence, native Excel workflows, and autonomous execution capabilities are the three things shown in live demonstrations during a claude.com webinar about Claude in finance. Anyone who wants to watch those capabilities demonstrated can find them in "Advancing Claude for Financial Services," which is offered on demand.